**Hi! I'm on Windows, and when I left Claude Code and chose to remove the worktree, the folder sometimes wouldn't go away. Has anything been done about that?**

Claude Code 2.1.286 changed the order of those steps. The Remove worktree option of the `/exit` command now runs after Claude Code stops the servers and shells that it started in the worktree. The reason matches what you saw: on Windows, those servers and shells could keep the folder from being deleted. The change concerns the servers and shells that Claude Code itself started there, which are now stopped first, with the worktree removal following.